A project or artifact is created on one day only, so adding up daily creation counts never counts it twice. For that reason, List User Activity (`GET /v1/organizations/analytics/users`, Claude Enterprise plan, `read:analytics` scope) returns exact creation totals over a date range, even though many of its other distinct counts are approximate there. Fields with this guarantee include Claude Design's `design_metrics.distinct_projects_created_count` and `chat_cowork_unified_metrics.chat.distinct_artifacts_created_count`, which covers chat artifacts made with Chat and Cowork unified (Cowork's features inside claude.ai chat) turned on.